Claude Opus 5.5 takes in text and images and replies with text. Its context window holds 1M tokens. The model has two listed cutoffs. The training data cutoff is June 2026. The reliable knowledge cutoff, defined as the date through which the model's knowledge is most extensive and reliable, is also June 2026. These specifications describe the legacy model whose Claude API ID is `claude-opus-5-5`.